Hannah is writing an allowlist for an LLM gateway that rebuilds every request and response from known fields. Her team uses Claude Code in auto mode, and she needs to know what must survive the trip.

Auto mode's server-side checks depend on these items passing through unchanged:

* The `safeguards` field in the request, along with the `dangerous-tool-use-2026-09-03` beta value
* `delta.safeguard_results` in the final `message_delta` event of a streaming response
* `safeguard_results` at the top level of a non-streaming response
* The `tool_use` IDs in the response

The results field sits in a different place for streaming and non-streaming responses, so Hannah covers both code paths. To verify, she compares a logged request and its response on each side of the gateway and passes through any of these items that is missing or has a different value.